**Q: What's the point of putting admin permissions into custom roles in Claude Enterprise?**

Anthropic gives two reasons. The first is that "fewer people need the keys to everything": a member who only handles billing or privacy can receive access to that one administrative area through a custom role, without being made an Owner. The second is that "work doesn't have to wait on the few who hold them." Once a member has access to the specific area through a role, a task there no longer depends on one of those few people being available. These admin permissions are part of custom roles on Claude Enterprise plans.